**Questions and answers on the Abacum plugin in the Claude marketplace**

*Where is the Abacum plugin listed?*
Its page is at claude.com/marketplace/plugins/abacum-ai, among the plugins in the Claude marketplace.

*What is Abacum?*
In its own description, Abacum is "the AI-native business planning platform." The plugin lets people put questions about their business to Claude and receive answers taken straight from their Abacum data.

*Who is it meant for?*
The listing says it is "Built for FP&A and finance teams and the business leaders they plan with." FP&A stands for financial planning and analysis.

*What kinds of work does the listing name?*
It names comparing scenarios, tracking performance against budget, and seeing the variance behind what moved. Each of these is said to draw on the same numbers that the team uses for planning.

*Does the plugin have tools for skills?*
Yes, it has two. They are called `abacum_list_skills` and `abacum_load_skill`, and they sit among the plugin's 24 listed tools.

*Does Anthropic vouch for how the tools behave?*
No. The page states that "Anthropic does not control which tools developers make available and cannot verify that they will work as intended or that they won't change." That sentence covers three separate points: the choice of tools belongs to the developer, Anthropic cannot confirm that they function as intended, and Anthropic cannot confirm that they will remain as they are.

*What does the page advise as a result?*
It tells users to use plugins only from developers they trust.